Suppose an agent on Claude Managed Agents (beta) cannot load a link that you wrote into its system prompt or listed in its `allowed_domains` allowlist. Neither location makes the link eligible, and the same goes for the rest of the agent's configuration, files attached to user messages, MCP tool results, text Claude wrote itself, and anything printed by `bash` or another sandbox tool. Putting the URL in the text of a user message fixes this, because `web_fetch` opens only addresses that have appeared in the session through a source it accepts.